# Choosing a setup path for Claude Code on Google Cloud

Claude reaches a Google Cloud project through two separate offerings, and the right Claude Code setup depends on which one you have and where you run Claude Code. Work through these questions in order.

**Who manages the offering?** Google Cloud's Agent Platform, formerly Vertex AI, is managed by Google. The other offering, Claude Models on Google Cloud (Anthropic managed), has Claude Code setup steps of its own. If your project uses the Anthropic-managed offering, follow that setup and skip the Agent Platform instructions below.

**Are you working in the Code tab of the Claude Desktop app?** Agent Platform in that tab is also set up differently:

| Who installed the Desktop app | What to do |
|---|---|
| Your organization | Ask your administrator to configure the app for Agent Platform |
| You | Follow the single-machine setup steps and enter the connection and model values for Agent Platform |

**Is this for you alone, for automation, or for a team?** When neither exception applies, Claude Code has two routes onto Agent Platform:

- The login wizard fits someone signing in with their own Google Cloud credentials. Run `claude`, select **3rd-party platform** at the login prompt, and then select **Google Vertex AI**. That menu entry keeps the old product name, but it leads to Agent Platform. From a session that is already signed in, `/login` brings up the same menu.
- Manual setup configures everything through environment variables, which suits CI or a scripted enterprise rollout.

A team deployment should take the manual route, and the model versions should be pinned before the rollout begins.